**`present_disclosure` (anthropics/commerce-agents)**

`present_disclosure` is a built-in presentation component of the shopping agent in the anthropics/commerce-agents repo, meaning a tool whose call produces UI for the host to render. Unlike the other shopping built-ins in `shopping_agent/enrichment.py`, it comes with a condition: it is registered only with `enable_disclosures`. Its content is filled from a method on the storefront backend:

```text
StorefrontBackend.get_disclosure
```